For work with the Zoom Video SDK on iOS, four parts of the API are singled out for attention: session lifecycle and context models; delegate callbacks for participant and media state; helpers for audio, video and share; and the chat/command and advanced control surfaces. That list of focus areas comes from the iOS Reference Map, a file under the video-sdk skill of Zoom's partner-built Claude plugin in the anthropics/knowledge-work-plugins repository on GitHub.